**Does disabling the Compliance API erase the Activity Feed?**

*If I turn off the Compliance API, do I lose my Activity Feed history?*

Your history stays. The Activity Feed is the part of Anthropic's Compliance API that returns an organization's activity events, through `GET /v1/compliance/activities`. Turning the Compliance API off doesn't delete events that were recorded earlier.

What you lose is new activity. Nothing new is recorded for as long as the API is off, and turning it back on restarts recording from that point. For example, if you disable it on Monday and re-enable it on Friday, events from before Monday remain and recording picks up on Friday. The activity between those two moments was never captured and can't be recovered.